A monitor that has silently stopped working is the problem that a monitor health check is meant to uncover. Teams that keep their observability data in Bronto can ask Claude to run such a check on their existing monitors and identify the ones that have failed in this way. The capability comes from the Bronto connector in the Claude marketplace, which gives Claude access to the Bronto platform.